Creating a Zoom meeting under Server-to-Server OAuth calls for naming the host explicitly. That is one of two runtime setup notes in the meeting, webhooks and OAuth refresh orchestration guide of the partner-built Zoom plugin in anthropics/knowledge-work-plugins, which warns against relying on `me` in this case. The guide's minimal flow fetches an access token from `TokenBroker`, its central token cache with a refresh lock, and then makes the create request:

```text
client request
  -> TokenBroker.getToken()
  -> POST /v2/users/{userId}/meetings
```

What fills that path segment should be the host's explicit `userId` or email.